# Code review: an organization script in the Anthropic TypeScript SDK

The script under review uses the beta `client.beta.organization` namespace, where `client` is the SDK client and each spread object holds that call's parameters.

```ts
const org = await client.beta.organization.retrieve();
const apiKey = await client.beta.organization.apiKeys.retrieve(apiKeyID);
await client.beta.organization.apiKeys.update(apiKeyID, { ...apiKeyParams });
const created = await client.beta.organization.externalKeys.create({ ...createParams });
const check = await client.beta.organization.externalKeys.validate(externalKeyID);
```

**Line 1.** The empty argument list is right. This method accepts nothing, requests GET /v1/organizations/me and yields a `BetaOrganization`.

**Lines 2 and 3.** `apiKeys.retrieve` needs only the ID, while `apiKeys.update` takes the ID plus a params object. They share /v1/organizations/api_keys/{api_key_id}, using GET and POST respectively, and both give a `BetaAPIKey`. If the script later enumerates keys, `apiKeys.list({ ...params })` calls GET /v1/organizations/api_keys and returns a `BetaAPIKeysPage`.

**Line 4.** External keys are a separate resource from API keys, with their own path. `create` posts to /v1/organizations/external_keys and returns a `BetaExternalKey`. The same type comes back from `retrieve(externalKeyID)` (GET) and `update(externalKeyID, { ...params })` (POST), both on /v1/organizations/external_keys/{external_key_id}. Listing uses GET /v1/organizations/external_keys and returns a `BetaExternalKeysPageCursor`.

**Line 5.** Do not annotate `check` as a `BetaExternalKey`. `validate` posts to /v1/organizations/external_keys/{external_key_id}/validate and its result is an `ExternalKeyValidateResponse`, a type name with no `Beta` prefix.

**Suggested addition.** If the script needs a cleanup step, `client.beta.organization.externalKeys.delete(externalKeyID)` sends DELETE /v1/organizations/external_keys/{external_key_id} and returns an `ExternalKeyDeleteResponse`.